**The ordering rule for a combined upgrade and move**

The ordering rule applies when you upgrade self-hosted Claude Managed Agents and also move its sandboxes to Agent Sandbox `v1beta1`. It turns on the cluster's GKE version:

* **Earlier than 1.36.3-gke.1767000:** Complete the release upgrade, and start the move only once you're sure you'll keep the new release.
* **1.36.3-gke.1767000 or later:** Upgrade the server chart. Then take the migration path for your GKE version rather than running the upgrade guide's `helm upgrade` for the sandbox chart.